**Local sessions under ZDR or HIPAA readiness**

ZDR (zero data retention) and HIPAA readiness each change what Anthropic's Compliance API records from local sessions, meaning sessions on users' machines. A local session for which ZDR is in effect is not captured. In an organization with HIPAA readiness enabled, capture is limited to Cowork and Claude Code local sessions, and their transcripts are stored for 30 days.